**Q: Claude just built a slide deck for me. Do I have to download it and upload it to my cloud storage by hand, or can Claude move it there?**

Claude can do the upload if your storage app is connected and supports files. The feature is called file transfers with connectors, and it works in both directions. Claude can send a file to a connected app, such as that presentation, and it can save a file the app offers, such as a contract you want to review together.

File transfers are in beta. They're rolling out gradually on Pro, Max, and Ultra plans, so you may not have them yet. On Team and Enterprise plans they're off until an owner turns them on, and the Free plan will follow.